**Q: I maintain a C codebase and want an agent that looks for memory-safety bugs. Is there a Claude example to start from, and does the bug hunting need custom tools?**

Start with "The vulnerability detection agent," a Claude Cookbook recipe by Eugene Yan from April 2026. It uses the Claude Agent SDK to build a vulnerability-discovery agent, and the hunting step runs on built-in file tools.

The agent does three things. It threat-models a C target, it hunts for memory-safety bugs in that target, and it triages what it finds into a structured report. The Cookbook lists the recipe under Claude Agent SDK and Cybersecurity.